# Questions and Answers: sandbox-runtime for Claude Code and Agent SDK Agents

**What is sandbox-runtime?**
It is a lightweight way to isolate an agent without containers, published at github.com/anthropics/sandbox-runtime. The operating system enforces its filesystem and network restrictions. Simplicity is the main advantage: the proxy and the filesystem restrictions come built in, so Docker configuration, container images and networking setup are unnecessary.

**Who is it for?**
Many single-developer and CI/CD use cases get a significantly higher bar from it with minimal setup. Deployments that require stronger isolation should look at containers and VMs.

**How does it restrict files?**
It relies on OS primitives, `bubblewrap` on Linux and `sandbox-exec` on macOS. These apply two lists by path: a write allowlist and a read deny list.

**How is it configured?**
Configuration consists of JSON-based lists of domains and filesystem paths.

**How does it restrict the network?**
On Linux, commands get their own network namespace. On macOS, they run under a Seatbelt profile. Their traffic goes through the built-in proxy, which allows the domains you configured, and a connection to an outside host fails if it skips the proxy.

**Does the proxy read encrypted traffic?**
Not by default. It checks the allowlist against the hostname that the client supplies, and it neither terminates nor inspects TLS. Code in the sandbox can therefore potentially reach hosts outside the allowlist through domain fronting or similar techniques. A TLS-terminating proxy that inspects traffic is the answer when your threat model requires stronger guarantees.

**Is an allowed domain automatically safe?**
No. When the agent has permissive credentials for an allowed domain, you need to ensure that it cannot use that domain to trigger other network requests or to exfiltrate data.